**Getting from a batch to its results in the Claude API**

Accessing the results of a Message Batch in the Claude API takes two steps. First, the client calls `GET /v1/messages/batches/{message_batch_id}`, the Retrieve a Message Batch endpoint, which is also the one used to poll for completion. Second, it makes another request, this time to the location given in that response. The response field holding that location is named `results_url`.

```
GET /v1/messages/batches/{message_batch_id}
```